From February to December 2027 runs the range of earliest tentative retirement dates for Active Claude Opus models, the ones Anthropic fully supports and recommends. On the Claude API and other Anthropic-operated platforms, retirement comes no sooner than February 5, 2027 for `claude-opus-4-6`, April 16, 2027 for `claude-opus-4-7`, and May 28, 2027 for `claude-opus-4-8`. After those, July 24, 2027 applies to `claude-opus-5`, September 22, 2027 to `claude-opus-5-5`, and December 21, 2027 to `claude-opus-5-6`.